A contractor building a recorder for a chess academy's online classes joins a session from her Windows app, and her logging never prints a line about sound. The functions meant to receive it are simply never called.

The Zoom plugin's raw audio capture guide for the Zoom Video SDK on Windows, found in Anthropic's knowledge-work-plugins repository, lists this problem as "No Audio Callbacks" and gives the cause as audio not being connected. Its fix is to connect audio inside the `onSessionJoin()` callback by calling `startAudio()` on the SDK's audio helper:

```cpp
void onSessionJoin() override {
    sdk->getAudioHelper()->startAudio();
}
```

The callbacks affected are the raw audio ones on `IZoomVideoSDKDelegate`, such as `onMixedAudioRawDataReceived`, which delivers all participants' audio combined. The guide treats silent audio as a different issue with a different cause: no one speaking, or everyone muted.